**Do new MCP tools inherit my toolset policy?**

*The MCP server we connect to ships new tools fairly often. If I set a default permission today, does it only cover the tools that exist right now?*

It covers future tools too. In Claude Managed Agents (beta), a policy set in `default_config.permission_policy` on an `mcp_toolset` entry applies to that MCP server's tools, including ones the server adds later. With this Python entry, a newly added tool also waits for your approval on each call:

```python
{
    "type": "mcp_toolset",
    "mcp_server_name": "github",
    "default_config": {"permission_policy": {"type": "always_ask"}},
}
```

The same inheritance applies to `always_allow`: tools added later would run without a check. Use that policy only for an MCP server that you trust.